"Why throw away two good steps because one broke?" asks an engineer reviewing a wedding-planning assistant. Her patch logs a failed browser step on a caterer's site and carries on with the rest.

The assistant uses Claude's browser use tool (`browser_toolset_20260801`), in which one turn can hold several calls, known as a batch action. The request's model, here `claude-opus-5-6`, planned the later calls assuming the earlier ones would succeed. In `left_click`, `type`, `key`, the typing presumes the click reached the guest-count field, and the Enter press presumes the number was typed. Once the click fails, those premises are gone, and actions on a live webpage can have real effects.

So the application skips the remainder. It returns `is_error: true` with a description for the failed call, and `is_error: true` with `Not executed: an earlier action in this turn failed.` for each later one.